**Why an agent narrates less after a settings change**

Suppose a Claude API agent running on Claude Opus 5.6 used to post brief notes before its tool calls, and after a configuration change those notes became rarer. One setting worth checking is effort. These notes are called progress updates, a beta feature of Claude Platform, and raising effort makes Claude Opus 5.6 and the other supported models produce them less often. Updates are optional in any case: a tool call has at most 1 update before it, and Claude can skip any of them.